**Breaking token usage out by user profile**

An ID such as `uprof_01M33NeYUQK2WV9PpYcsPHLi` in a usage row identifies the user profile credited with those tokens. Rows carry such IDs when a request to the Claude API's beta endpoint `GET /v1/organizations/analytics/usage` includes `group_by[]=user_profile_id`. Any usage that did not name a profile has null instead of an ID. The field holding the value is `group.user_profile_id`, and it stays unpopulated in reports that use other groupings only. Organizations with HIPAA readiness enabled get a 400 error from the endpoint.